**Q: `sandbox_egress_restricted`: which Anthropic Python SDK calls list this error? I assumed it was only a plugin thing.**

It is wider than plugins, and plugins actually came second. The Anthropic Python SDK first added the `sandbox_egress_restricted` error to Admin API write methods in version 2.7.0, released on 2026-11-09. Ten days later, version 2.11.0 (2026-11-19) added the same error to Admin API plugin methods. Your error handling should therefore account for it in both places: on Admin API write methods from 2.7.0, and on Admin API plugin methods from 2.11.0.